The "Brief status update" template in the client-letter skill of Anthropic's legal-clinic plugin (claude-for-legal repository) gives one line on what happened, one "What's next" line, and a reassurance that the client need not act right now. A student sign-off closes it.

```markdown
Dear [Client],

Quick update: [one-line what happened — "We filed your answer with the court
on [date]" / "We sent the demand letter to your landlord on [date]"].

**What's next:** [one line — "We're waiting for their response" / "The court
will schedule a hearing and let us know the date"].

You don't need to do anything right now. We'll let you know when we do.

[Student name]
Law Student, Certified Legal Intern
Under the supervision of [Supervising Attorney]
[Clinic name] | [phone] | [hours]
```